**Does built-in injection scanning replace your own safeguards?**

No. Running the browser in isolation, allowlisting domains, checking URLs and having humans confirm consequential actions all still matter. What Anthropic adds is model training to resist planted instructions, plus automatic scanning of browser output like screenshots and page text. If the scan spots a likely injection, the model (for example `claude-sonnet-5-5`, one of the supported models) is steered to verify that you were the origin of the instruction before it acts. Prompt injection classifiers perform this scanning for the Claude API's browser use tool, `browser_toolset_20260801`.